**I've always set a thinking budget with `ThinkingConfigEnabled` in C#. After switching to a newer Claude model I get a 400. Did something change?**

Yes. The fixed budget form, `new ThinkingConfigEnabled { BudgetTokens = N }`, is removed on Fable / Mythos 5/5.1/5.2, Opus 4.7+, and Sonnet 5+, and the Claude API returns a 400 if you send it to any of them. On Opus 4.6 and Sonnet 4.6 it is deprecated instead of removed.

The replacement for all of these models is adaptive thinking, where Claude chooses when and how much to think. In the Anthropic C# SDK, change the property on `MessageCreateParams` to:

```csharp
Thinking = new ThinkingConfigAdaptive { Display = Display.Summarized },
```